**Q: What goes into the data inventory for a Pitch Agent deck, and how is it lined up against the template?**

In the content mapping workflow of the pitch-deck skill (Pitch Agent plugin, `anthropics/financial-services` repository), step 1 lists all available data: market size figures and ranges, growth rates such as CAGR (compound annual growth rate) and YoY (year over year), company names and descriptions, segment definitions, financial metrics, source citations and dates, and footnote content. Step 2 matches that data to the template with a three-column table, filled in for each template section:

| Template Section | Required Data | Source Location |
|---|---|---|
| [Section name] | [Data needed] | [Where to find it] |

Each row names one part of the template, the data it needs, and where to find that data.